Consider a platform team that manages its Claude Enterprise MCP tunnel stack through Kustomize and reaches a maintenance step written only for Helm and Docker Compose. The same gap can face teams on Argo CD or plain `kubectl apply`. One rule covers them all: unless the step says otherwise, a step that lacks directions for your tool is carried out by following the Helm instructions.